To tell whether a Claude API Workspace has been archived, look for a `null` or a datetime in one field of its `BetaWorkspace` object. A `null` means that the Workspace is not archived, while an RFC 3339 datetime string states when archiving happened. That field is `archived_at`. The time of creation uses the same RFC 3339 format and appears in `created_at`. Both are part of the response from the beta Create Workspace endpoint, `POST /v1/organizations/workspaces`.